An engineering manager named Ingrid collects requests from her team about Claude Code. One developer is tired of reformatting files by hand, another wants protection against changes to production files, and a third keeps switching windows to check whether Claude has finished a long task.

All three requests match common uses of hooks, which are commands that Claude Code always runs at specific points in its lifecycle. The common use cases are auto-formatting after file edits, logging all executed commands for compliance, blocking dangerous operations such as modifying production files, and sending yourself a notification when Claude finishes a task.

Ingrid's team configures each hook in `settings.json` by choosing an event and a command. `PostToolUse`, which runs after a tool call completes, suits formatting and logging. `PreToolUse`, which runs before a tool call, is the event for blocking dangerous operations.